Identity verification for the Cyber Verification Program (CVP) calls for information about the person applying and, where relevant, the organization. An individual needs a valid government-issued photo ID as a physical document: a passport, driver's license, state/provincial ID card, or national identity card. Photocopies aren't accepted. A phone with a camera is needed too, since you may be asked to take a live selfie. Someone verifying on behalf of an organization also needs its legal name, address, and business registration number.